When the aim is a written answer that rests on what Oxford Economics has set out in its reports and research, the Oxford Economics MCP connector for Claude has a tool for the purpose. Narrative answers of this kind come from EconomicAnalysis, which sits in the connector alongside a second tool, EconomicData.